`--full` and `--redo <section>` are the two options that the regulatory-legal plugin's cold-start-interview skill offers when a quick start finishes. The first runs the whole interview and can be used at any time; the second repeats a single part.

```
/regulatory-legal:cold-start-interview --full
/regulatory-legal:cold-start-interview --redo <section>
```

The closing message of quick start also tells the user that when a skill's output feels off, the cause is usually a default that should be tuned, and that the skill will say which one. The plugin is in the anthropics/claude-for-legal repository.